`poller.Next()`, `poller.Current()` and `poller.Err()` are the methods for consuming the Go SDK's work poller on a Claude Managed Agents self-hosted environment. The poller is set up through `environments.WorkPollerOptions`, whose fields are `EnvironmentID`, `EnvironmentKey`, `BlockMs`, `ReclaimOlderThanMs`, `Drain` and `AutoStop`. The example below is non-blocking, stops on an empty queue and leaves the stop call to the launched container.

```go
poller := environments.NewWorkPoller(ctx, client, environments.WorkPollerOptions{
	EnvironmentID:      environmentID,
	EnvironmentKey:     environmentKey,
	BlockMs:            param.Null[int64](),
	ReclaimOlderThanMs: param.NewOpt[int64](2000),
	Drain:              true,
	AutoStop:           param.NewOpt(false),
})
```